**`error_code` in beta error details objects**

`error_code` is the field that every error details object in the Claude API's Beta reference carries. In each object it is fixed to one string, and that string identifies the error. Two examples show the pattern:

```
BetaCMEKNotRuledOutErrorDetails object
  error_code: "cmek_not_ruled_out"

BetaStorageInUseErrorDetails object
  error_code: "storage_in_use"
```

CMEK in the first name refers to customer-managed encryption keys.